Visitors to a cooking school's chat often ask about catering for weddings, a service the school has never sold. The developer, working in Python with the Claude API, wants a friendly no that keeps the visitor interested in the classes.

A sample exchange in the prompt can demonstrate this guardrail, meaning a limit on what the assistant offers. Anthropic's insurance chatbot example for Claude Opus 5.6 includes one in its `EXAMPLES` string: the customer asks for commercial insurance, and the assistant politely says it is unavailable, then points to products the company does sell.

```text
<example 1>
H: Hi, do you offer commercial insurance for small businesses?

A: Ah! Unfortunately, we don't offer commercial insurance at this time.
However, we do provide a range of personal insurance products including car insurance and electric car insurance.
Would you like to know more about these offerings?
</example 1>
```

The school's version swaps in catering as the request and cooking classes as the alternative.